If the **Dialog expiry** row is missing from `/config` in Claude Code, there are two possible reasons to check. The installed version may be older than v2.1.232, the first one that has the row. Alternatively, managed settings deployed by your organization or the `--settings` flag may already supply the value, in which case the row is hidden. When the row is visible, a choice made there is saved in your user settings under the key `dialogExpiry`, the deadline for dialogs such as those forwarded to remote clients.